**Q: A teammate told me Claude Code caps MCP tools at five minutes over HTTP, so our 12-minute job is impossible as one tool call. True?**

No. Five minutes is Claude Code's default idle timeout for a server reached at a URL over HTTP, and the idle timeout doesn't limit a tool's total running time. It limits only how long the tool can go without sending a progress update, which is a short message that says how far along the work is.

A 12-minute job fits in one call if it keeps reporting. A tool that installs software on 12 tablets and sends an update about once a minute never gets near five minutes of silence.

The Claude app works differently: on the web and desktop, it limits a remote MCP server's tool call to four minutes in total.